`text()` and `read()` are methods on the raw response in the `anthropic` Python SDK 1.x, and they take the place of two 0.x properties. `r.text()` replaces `r.text`, and `r.read()` replaces `r.content`, so the second one changes its name as well as gaining parentheses. The breaking change covers `.with_raw_response` results from sync clients (`APIResponse`) and from async clients (`AsyncAPIResponse`); on the async class the calls are also awaited.

| 0.x | 1.x sync | 1.x async |
|---|---|---|
| `r.text` | `r.text()` | `await r.text()` |
| `r.content` | `r.read()` | `await r.read()` |